**Noticing trouble without notifications**

To learn that a proposal is waiting for a human, that the breaker has tripped or that the audit collector is dead, an operator has to look, because each event leaves nothing more than a line in a file or terminal. The suggested practice is to monitor the ledger for `"action": "escalate"`, `"kind": "stop"` and `"kind": "audit_gap"`, and to put the services under a supervisor that brings them back up. That advice comes from the README of the openshell-policy reference in anthropics/claude-quickstarts, which lists "No alerts" among its limits.